When someone leaves a Claude Console organization, one Claude Admin API call ends their membership, and when their job changes, another call reassigns their organization role. Before either runs, the shell needs `ANTHROPIC_API_KEY` unset and an access token exported as `ANTHROPIC_AUTH_TOKEN`. With the Python SDK, the departure is handled by `client.organization.users.remove("user_...")` and the role change by `client.organization.users.update("user_...", role="developer")`.

```python
client = anthropic.Anthropic()

removed_user = client.organization.users.remove("user_01WxYzAbCdEfGhJkMnPqRsTu")
print(f"id: {removed_user.id}")
```